**Q: Helm install of a Claude Enterprise MCP tunnel, own certs. Got new `tls.crt` and `tls.key`. How do I push them?**

Update the Kubernetes Secret that `serverCertSecret` names, `tunnel-tls`. After the new certificate has passed its checks, run this from the directory that holds the two new files:

```bash
kubectl -n mcp-tunnel create secret generic tunnel-tls \
  --from-file=tls.crt --from-file=tls.key --dry-run=client -o yaml |
  kubectl -n mcp-tunnel patch secret tunnel-tls --patch-file /dev/stdin
```

The first command renders the Secret as YAML in a client-side dry run, and the second patches the existing Secret with that output. If your install has a name other than `mcp-tunnel`, use that name in its place. Write the files to each install of the tunnel, then check that the proxy loaded them.